Keeping Google Calendar available to Claude while Gmail is switched off is possible because every Google connector has its own toggle. There are six of them: Gmail, Google Calendar, Google Drive, Google Docs, Google Sheets, and Google Slides. The toggles are reached from below the chat interface by clicking the plus sign and hovering over "Connectors."